The cache control placement rule that the Claude API adopted on May 1, 2025 covered `tool_result` and `document.source`. Cache control had to be specified directly in the parent `content` block. One exception existed for backward compatibility: when the API detected cache control on the last block in `tool_result.content` or `document.source.content`, it automatically applied it to the parent block instead. Cache control on any other block within those two produced a validation error.